A bucket that will receive Anthropic inference data has to be ready, with Anthropic's access to it already set up, before Terraform creates the matching resource, because creation and activation happen in the same step. An earlier condition sits with Anthropic, which must turn on External Storage for the organization. Both requirements apply to `anthropic_beta_external_storage` in the Anthropic Terraform provider.